Rung 5 of the normalization ladder in the claude-for-manufacturing plugin can strip a part's revision, but the revision is kept: the consolidated dataset preserves it in a nullable column called `part_revision`. A separate naming rule in the same contract covers maintenance tickets. The name `work_order` is never used for the maintenance work order column. On the `maintenance_work_orders` tab, where that column is required, it is called `maintenance_wo`.